`repo` and `branch` are the two parameters of a `https://claude.ai/code/new` link that choose the code for a new Claude Code session in the Claude app for iOS and Android. `repo` names a GitHub repository in the form `owner/name`. `branch` picks a branch of that repository, and it requires `repo` in the same link. If the app isn't installed and the link opens in the browser, `branch` is ignored.

```text
https://claude.ai/code/new?repo=acme/web-gateway&branch=main
```